A finished report that marks a few files as not covered is more useful than a run that ends because a single agent broke. To ask for that behavior from a Claude Managed Agents (beta) agent with dynamic workflows, describe it in the agent's domain terms:

```text
One agent failing must not fail the run. List a file whose agent failed as not covered.
```

The first half keeps the workflow run going, and the second makes the missing items visible. Both halves go into the agent's system prompt as its failure-handling line.